**Q: I read the full Compliance API Activity Feed with no filter and resume from my saved cursor each run. Surely that can't skip a Security posture event?**

It can. Dropping the filter decides which types you receive, but it does nothing about timing. A Security posture activity (`org_security_control_attestation_updated`) can become queryable later than the feed's usual 1-minute indexing lag, and its `created_at` is then already in the past.

An integration that only moves forward has passed that point by the time the activity appears, so it never sees it. This holds whether you resume from a cursor or advance `created_at.gte` after each run. To catch such activities, re-read a 4-hour window on every run and a 15-day window once a day, and skip any activity `id` you have already stored.